The **Select roles to exclude** selector is where a Claude Enterprise organization picks the roles to leave out of Inference hooks, the feature that gets verdicts from an AI security server. Changing the selection requires identity management permission. The list begins empty, and while it stays that way every governed request is inspected, unless **Inspect** is set to **Only selected roles**. Who holds each role is handled elsewhere, on the roles admin page (**Manage roles**).